Gathering a person's priorities, calendar and updates for the week into one summary is the goal of the hands-on project in an Anthropic webinar for new Cowork users. That project, a personal weekly digest, is built live with Cowork under the topic "Building your weekly digest" in the session "Building your first workflow with Cowork."